**The note ahead of a tool call**

The pre-call note is a brief remark Claude makes just before invoking a tool, such as "I'll start with the product record." in the illustrative output of Anthropic's inventory agent on `claude-opus-5-6` with adaptive thinking. On the Claude API it prints as a `text` block, with one exception. If the note is a progress update, it prints as thinking. A program that labels output by block type can therefore show these notes under either label.